Most tickets at a 3D-printing slicer company are ordinary, but a handful each month are very hard. The lead developer assumes the frontier Claude model has a single high price per job and has ruled it out.

On Claude Platform, the effort level is chosen per request, and for Claude Fable 5.2 it moves the cost a great deal. On Anthropic's internal agentic-coding benchmark of 370 repository tasks, with one attempt per task, Claude Fable 5.2 alone scored 88.9% for $1.05 USD per attempt at `low`. At `high` it scored 93.5% for $5.39 USD per attempt.

`high` is the default effort of Claude Fable 5.2 on the Messages API, so the cheaper result requires setting `low` explicitly. The team could use `low` for ordinary tickets and keep `high` for the hard ones.